**Q: We're shutting down our self-hosted Claude Managed Agents sandboxes on Kubernetes for good. What tends to get left behind that I should check for?**

Check storage and the environment key. A sandbox claim that remains keeps its volume, so stop the dispatcher, delete the warm pool and every claim (on `gke`, every sandbox too), and repeat the check until it prints `No resources found in cma namespace.` before you uninstall the `cma-sandboxes` release:

```sh
kubectl -n cma delete sandboxclaims --all
kubectl -n cma get sandboxes,pods,pvc
```

An empty namespace does not prove that the disks are gone. If the volumes used a `Retain` storage class, the backing disk is kept. Finally, the environment key is yours to deal with: revoke it if the environment is not moving elsewhere.